"Everyone should be a builder" is a TELUS philosophy that, according to Anthropic's customer story, Claude turned from aspiration into reality. Team members with ideas had often met technical barriers that required months of support from development teams; with Claude, they could innovate in real time. Senior leaders who had not written code in decades were creating Slack applications to streamline daily operations.